Turning on the beta Enterprise Frontier Safeguards (EFS) for a second workspace can bring back a prompt that you already answered for the first. It's required, and it appears once per workspace activation in the Claude Console, not once per organization. On Claude Models on Google Cloud (Anthropic managed), it affects organizations that already have EFS access and hold both Legacy Zero Data Retention (ZDR) and a Business Associate Agreement (BAA) with Anthropic. The prompt is a checkbox about protected health information.